The primary thread classifies two groups of errors as stops in a Claude Managed Agents (beta) session with async tools, so neither group belongs with the errors that end scripts. The first group is any error about an image, a document, a URL, or a file. The second is the two causes of `model_request_failed_error` listed on the Managed Agents errors page. Each of those two causes is an `exhausted` error from a model request, meaning a `session.error` event from a model request whose `retry_status` has the type `exhausted`.